**Q: My understanding is that Claude Code doesn't run my shell start-up files until I approve the first Bash command. So if I refuse it, nothing has run, right?**

That is not a safe assumption since Claude Code 2.1.327. To speed up a session's first Bash command, that release lets shell start-up files run before the command is approved. They may run even if the command is then refused, so a refusal does not guarantee that your start-up files were left alone. To turn this head start off, set the following variable:

```
CLAUDE_CODE_DISABLE_SHELL_HEAD_START=1
```

Setting it also gives up the speed improvement, since the early run of the start-up files is what makes the first Bash command faster.